An attach of an Amazon S3 bucket triggers a new check by Anthropic when the bucket has been activated and no workspace uses it yet. In Enterprise Frontier Safeguards (beta) customer-owned storage on Claude Platform, that means a default encryption key changed since activation gets the attach refused. Look at your IAM role names before you react. With fixed names such as `anthropic-efs-ingest`, the same bucket shouldn't be registered again, and you create a new bucket with the setup file.